**Q: Am I right that Claude's Teamtailor plugin can edit the job postings themselves, and not only work with applicants?**

Yes. On the job side, the Teamtailor plugin for Claude can update postings with three kinds of content: screening questions, required skills and traits, and interview kits. The plugin's tool list has a matching tool for each one: `add_job_question`, `add_job_skill_or_trait` and `add_job_interview_kit`. Its Claude marketplace listing closes the description of these features by calling them "everything a recruiter needs to keep candidates moving toward an offer", which is the listing's own characterization of the plugin.